A game developer has just edited the layout code of her Claude Code mod, which displays build results in a row above the prompt. After the edit her row is gone, although another mod's row still draws. She wants to know whether her own code is to blame before bothering anyone else.

One possible cause is that the tree her `ui.render` hook returns, the structure of elements to draw, fails validation. The debug log settles it. She starts a session that writes one:

```bash
claude --debug
```

Then she searches the log for `ui.render hook skipped` or for `does not validate`. A matching line names what is wrong, and she fixes that. With no match, the remaining suspects are the band's shared limits and another mod hiding or drawing over her row.